An 85.6% drop in token use, from 110,473 total tokens down to 15,919, was recorded in a team expense analysis run with `claude-sonnet-4-6` on the Claude API. The larger number came from traditional tool calling, which sent raw tool results through the model's context. The smaller number came from letting Claude write code to call the tools and process the results in the code execution environment. That technique is Programmatic Tool Calling (PTC), and the comparison appeared in the Claude Cookbook on November 24, 2025.